**Test plan: verifying `view` in a handler for the Claude memory tool**

Scope: the handler is the application code that runs the file operations Claude requests through the memory tool (Claude 4 and later models). These cases cover the `view` command, which returns a listing for a directory path and contents for a file path.

*Fixture.* Store two files, `customer_service_guidelines.xml` and `refund_policies.xml`, in whatever backs the `/memories` prefix, for example a per-user directory or keys in a database.

*Case 1: directory.* Send `{"command": "view", "path": "/memories"}`. In Anthropic's example exchange, the listing reaches up to 2 levels deep, omits hidden items and `node_modules`, and prints a size, a tab and a path on each line:

```json
{
  "type": "tool_result",
  "tool_use_id": "toolu_01C4D5E6F7G8H9I0J1K2L3M4",
  "content": "Here're the files and directories up to 2 levels deep in /memories, excluding hidden items and node_modules:\n4.0K\t/memories\n1.5K\t/memories/customer_service_guidelines.xml\n2.0K\t/memories/refund_policies.xml"
}
```

*Case 2: file.* Send `view` with `"path": "/memories/customer_service_guidelines.xml"`. To match the same example, the content opens with "Here's the content of /memories/customer_service_guidelines.xml with line numbers:", and every following line carries its number and a tab, as in `     1\t<guidelines>`.

*Case 3: pairing.* For each request, confirm that the reply has type `tool_result` and that its `tool_use_id` repeats the `id` from Claude's `tool_use` block.

*Case 4: escape attempt.* Send a path that lies outside `/memories`. The handler must reject it. All memory operations have to be restricted to that directory to prevent path traversal, in which a request reaches storage beyond the memory area.